Priya runs internal tooling at a logistics company. Each quarter her team approves a new set of add-ons for one group of Claude Tag sessions, and she wants a script to install exactly that set in one step.

The method for this is Update Bundle Plugins, one of the Claude API's beta organization endpoints for Claude Tag. A Bundle holds a list of Plugins, which load in the sessions that can use the Bundle. The method replaces that list:

```
POST /v1/organizations/claude_tag/bundles/{bundle_id}/plugins
```

Her script puts the Bundle's `capp_` identifier in the path and sends the approved list in the `plugin_ids` body field. Since the call replaces the whole list, any Plugin she omits is dropped from the Bundle. Newly added Plugins must be available to her organization, and a Bundle that is managed in claude.ai rejects the update with HTTP 400.